**When another session blocks screen control**

Two Claude Code sessions cannot control a Mac together. The first one to use computer use holds a lock for as long as it stays open, and a later session sees the message "Computer use is in use by another Claude session". Exit the session that owns the lock to clear the problem. If that session has crashed, no manual cleanup of the lock is needed, because it is freed automatically when Claude finds that the process has stopped running. This applies to computer use in the Claude Code CLI, which is in public beta on Team and Enterprise plans.